Legal is a plugin listed in the Claude marketplace, at claude.com/marketplace/plugins/legal, for in-house legal teams. Its listing says that it speeds up three kinds of work: contract review, the triage of non-disclosure agreements (NDAs), and compliance workflows. Beyond those, the plugin helps lawyers draft legal briefs, organize precedent research and manage institutional knowledge.